A two-person team behind a hiking-route planner keeps a `NOTICES` file listing each dependency's terms. Their web service runs the Python `anthropic` package at 2.0.0, their release scripts use the `ant` CLI at 2.0.0, and an old batch job is pinned to an earlier Python package version. They want to know whether one line can describe all three.

It can't, because the license follows the version. The Claude API SDKs and the `ant` CLI are under the Apache License, Version 2.0, starting with the first releases that use API version `2026-10-21`. For both the Python package and the CLI, that release is 2.0.0. Earlier versions remain under the MIT License.

The web service and the scripts therefore get Apache 2.0 entries, and the pinned batch job keeps its MIT entry until it is upgraded. No code changes are needed for the new license.